**Q: A teammate says we must end every open Claude Mythos 5 thread and start fresh on 5.2 because old reasoning is unreadable across versions. True?**

Not in that direction. Claude Mythos 5.2 can read the `thinking` blocks, which carry the model's reasoning, that Claude Mythos 5 produced. A conversation that starts on `claude-mythos-5` and continues on `claude-mythos-5-2` keeps its earlier reasoning. Change the model ID and keep passing the thinking blocks back unchanged.

Your teammate's concern does hold for the reverse move: Claude Mythos 5 can't read blocks from Claude Mythos 5.2, so the API drops them, and the request succeeds without them. Confirm that your organization has access to Claude Mythos 5.2 before switching.